**Q: The Accounting Email Listener from claude-agent-sdk-demos won't authenticate with Gmail. Where do I start?**

Begin with `credentials.json`, the OAuth client file downloaded from the Google Cloud Console. Confirm it is in the correct location, which is the email-agent directory. If it is there and authentication still fails, delete `token.pickle`, the Gmail token that the Python script saved on its first run, and re-authenticate by starting the listener again:

```bash
source venv/bin/activate
python accounting_email_listener.py
```

Gmail API error messages printed in the console are also worth reading. Both files are sensitive, so keep them out of version control while you troubleshoot.